**What tools come with the Honeycomb connector for Claude?**

The Honeycomb connector in the Claude marketplace lists 13 tools for working with a honeycomb.io account. Eight of them start with `get_`: `get_dataset`, `get_dataset_columns`, `get_environment`, `get_query_history`, `get_slos`, `get_team_info`, `get_trace` and `get_triggers`. Two start with `list_`: `list_datasets` and `list_environments`. The remaining three are `run_unsaved_query`, `search_columns` and `feedback`. These tools belong to a connector whose stated purpose is querying and exploring observability data and SLOs (service level objectives), with that data coming from OpenTelemetry or dozens of other sources.